A car-insurance company has Claude behind its quote explainer, its accident-intake form and its renewal emails, and each is being improved in a separate loop of eval runs and edits. The manager keeps a chat message with three file paths pinned so she can find the results.

That pinned list can be generated instead. The `/claude-api hillclimb` workflow keeps every improvement loop, called a flow, in a child directory of `.claude/hillclimb/` with its own HTML report. When flows run in parallel, the full report viewer links them from one page:

```
build-report.mjs --index .claude/hillclimb/
```

Run with `node` or `bun`, this writes an `index.html` pointing to every child flow's report. Indexing belongs to the full viewer, `shared/evals/report/build-report.mjs` in the claude-api skill. The lite builder, `build-report-lite.mjs`, does not offer it.